**`enabled` and `permission_policy` in `tools.mcp_toolset.configs`**

`enabled` and `permission_policy` are the two optional attributes of a `tools.mcp_toolset.configs` entry in `anthropic_beta_bedrock_agent`, the Anthropic Terraform provider's resource for a Managed Agents agent on Amazon Bedrock. `enabled` is a Boolean that says whether this MCP tool is enabled. `permission_policy` holds the permission policy for this tool. Each one overrides the toolset's `default_config` setting for the tool given in the entry's `name`.

```terraform
configs = [{
  name              = "example_tool"
  enabled           = true
  permission_policy = { always_ask = {} }
}]
```